An organization that has Claude run sandboxed code for 1,650 hours in a month, without the web search or web fetch tools, pays $5 for those hours: the first 1,550 are free, and the remaining 100 cost $0.05 each. Had the code been run together with web search or web fetch, it would have carried no charge. Those are the pricing terms of the Claude API's code execution tool, with the free hours counted monthly per organization.